An engineering manager at a large company labels work by cost code and wants the same labels on what his team does in Claude. He also has older labeled projects that he may convert to the new format.

On the Claude Enterprise plan, project tags do this. They are in beta, and Anthropic gives cost codes as an example of a tag. Tags can be added to new Claude projects, the redesigned kind announced on November 30, 2026, by the member who created the project, with some limits. The manager can tag the projects he created, while a teammate's project is tagged by that teammate.

His older projects are classic projects, the earlier folder-style kind. Projects upgraded after November 30 keep their tags, so those he upgrades after that date retain their labels.